# Code review: a Python error handler for Claude Tag Bundle updates

This review covers a script that adds plugins and repositories to a Bundle, the Claude Tag object that holds them, through the Claude Tag API (beta, Claude Enterprise organizations only). The first draft logged the status and stopped. Plugin errors and repository errors all have status `400`, so the status alone can't separate them. The revision takes the parsed JSON error body and branches on the code.

```python
def explain(body):
    details = body["error"].get("details", {})
    code = details.get("error_code")
    if code == "plugin_not_available":
        return ("check these plugin IDs", details.get("plugin_ids"))
    if code == "plugin_limit_exceeded":
        return ("send 200 or fewer distinct IDs", None)
    if code == "repository_renamed":
        return ("use these names", details.get("current_names"))
    if code == "repository_limit_exceeded":
        return ("send a list within the limits", None)
    return (body["error"]["message"], None)
```

**On `plugin_not_available`:** an added ID names no plugin that the organization can add, so each returned ID needs checking against the conditions for adding plugins. If the script has just uploaded the plugin, it should retry after the content scan finishes.

**On `plugin_limit_exceeded`:** a request that adds a plugin may hold at most 200 distinct IDs in `plugin_ids`. The script can count them before sending.

**On `repository_renamed`:** an added entry is a repository's former name. Swap in the name from `current_names` and resend the list.

**On `repository_limit_exceeded`:** log the message too, because it has two forms. One says that a list gaining an entry holds at most 1000 entries, and notes that `owner/*` in `repositories` grants a whole GitHub organization. The other says that the Bundle would hold access in too many GitHub accounts, or to too many repositories in one.